A solo developer is about to build her first assistant for a chain of bike repair shops. Nothing is written yet, and she wonders whether a migration toolkit she found on GitHub is the right place to begin.

The toolkit is the single agent loop kit (anthropics/single-agent-loop-kit), which moves a multi-agent system toward one agent loop. Its README says that someone with no subagents yet does not need the kit. The advice for her case is to start with one loop, read `reference_loop/loop.py`, and add tools and skills as testing shows she needs them. That file is a small single agent loop to read and copy from. It shows parallel tool batches, skills on demand, tool search, budgets, a write gate and an optional verifier.